Claude Design is offered on six Claude plans: Free, Pro, Max, Ultra, Team, and Enterprise. It now runs inside Claude, where new designs, design systems, and slide decks are created as artifacts. The standalone site at claude.ai/design closes on December 14, 2026. On Enterprise plans, design systems are off by default, so an owner should check that they are turned on.